**Allowlist plus harness gate: that's two security layers, correct?**

*Mapping out what protects my machine during unattended `/claude-api hillclimb` rounds.*

Count just one. The security boundary is the session allowlist entry for the eval runner command. The eval scaffold's harness-integrity gate sits on top of it as a change detector: it hashes the runner, any lockfile beside it or in the directory it runs from, and the files in `_state.json.harness_paths`, then exits with code 2 if the hash differs from the one last recorded with `--approve-harness`. It has no power over an agent that can already write anywhere you can, and it ignores `node_modules/`, interpreter or SDK versions and unlisted files. Containment comes from scoping the allowlist to the one runner command.